The Vapi MCP connector lets Claude see the phone numbers in a user's Vapi account and which agent each number routes to. Vapi is a platform for voice AI agents that make and answer phone calls. The connector's Claude marketplace listing calls this capability managing phone numbers, and the phone number tools include `get_phone_number` and `list_phone_numbers`.